**Q: A colleague told me Claude Mythos 5.2 gets switched off on November 9, 2027. Is that a hard shutdown date?**

Your colleague has the date right but the meaning wrong. November 9, 2027 is the earliest that Claude Mythos 5.2 (`claude-mythos-5-2`) can be retired. Anthropic's commitment is that retirement will come no sooner than that day, which is different from scheduling a shutdown on it.

The model was released on November 9, 2026, so the commitment covers one full year from launch. Its status is "Active (verification required)", meaning that it is in service for organizations verified through Anthropic's verification programs, such as the Cyber Verification Program.